An integrator named Yuki has been handed a warehouse vendor's MCP server and asked which notifications it can send and how they can be delivered. One type that the vendor mentioned by email seems to be unavailable.

The Events tab of the MCP Inspector web client answers both questions. It appears only on a modern-era connection to a server that declares the Events extension (`io.modelcontextprotocol/events`). Its **Event types** list shows the result of `events/list`, with each type's description and the delivery modes that type supports.

Types that the Inspector excludes because of invalid `x-mcp-header` annotations do not simply vanish. They are listed along with the reason, so if the missing type was excluded that way, Yuki can pass the exact explanation back to the vendor.